# Study card: Claude models grouped by tool use system prompt size

A Claude API request that uses `tools` receives an automatic system prompt whose tokens are billed. Many models share a size, so grouping by number is easier to memorize than grouping by family. Each pair gives the tokens for `tool_choice` `auto` or `none` first, then for `any` or `tool`, with at least one tool provided.

**Under 300 for `auto` and `none`**

- 285, second count not listed: Claude Opus 5.6 and Claude Sonnet 5.6
- 286, second count not listed: Claude Opus 5.5 and Claude Sonnet 5.5
- 286 and 406: Claude Opus 5 and Claude Haiku 5.5
- 290 and 410: Claude Opus 4.8

**In the 300s**

- 313 and 315: Claude Opus 4.1, Claude Opus 4 and Claude Sonnet 4
- 354 and 474: Claude Sonnet 5

**Just under 500**

- 496 and 588: Claude Opus 4.5, Claude Sonnet 4.5 and Claude Haiku 4.5
- 497 and 589: Claude Opus 4.6 and Claude Sonnet 4.6

**Largest**

- 675 and 804: Claude Opus 4.7

**Availability.** Four of these models are retired with exceptions. Claude Sonnet 4 and Claude Opus 4 remain on Claude Models on Google Cloud (Google managed). Claude Opus 4.1 remains there and also on Bedrock. Claude Sonnet 4.5 remains on Amazon Bedrock (bedrock-runtime).

**Easy to confuse.** Matching version numbers do not guarantee matching counts: Claude Sonnet 5 needs 68 more tokens than Claude Opus 5 in either setting. Within the Haiku family, Claude Haiku 5.5 is smaller than Claude Haiku 4.5 by 210 tokens for `auto` or `none` and by 182 for `any` or `tool`.